**Comparing Claude Code's modelPicker and modelPricing settings**

Claude Code has two similarly named settings for organizations, `modelPicker` and `modelPricing`. Anthropic announced them in the same changelog entry, but they govern different things: one shapes the list of models, and the other changes which prices are shown.

| | `modelPicker` | `modelPricing` |
|---|---|---|
| Question it answers | Which models do developers see? | Which rates do cost figures use? |
| Where it takes effect | The `/model` command | `/cost`, the status line and telemetry |
| What it brings in | An ordered, labeled set of models | The organization's contracted rates |
| Relation to the default | Added to the built-in lineup, or replacing it | Used instead of list price |

The `modelPicker` setting is about curation. An organization chooses the models, puts them in order and labels them, and developers find that list under `/model`. Entries may be Amazon Bedrock model IDs or Google Cloud model IDs. The organization also has two ways to apply its set. It can extend the built-in lineup, which is the list of models that Claude Code comes with, or it can substitute its own set for that lineup.

The `modelPricing` managed setting is about figures. It makes the `/cost` command, the status line and telemetry use the rates in the organization's contract in place of list price.

The difference shows in what a developer notices. After an organization sets `modelPicker`, the change appears in the choices under `/model`. After it sets `modelPricing`, the change appears in the cost numbers.